Raw definitions passed to `add_tools()` on the Anthropic Python SDK tool runner (`inline-tools-2026-09-15` beta) are meant for server tools, which the API runs. The runner never runs one itself: a call to it gets a "not found" error result and a warning, and the runner stops running a function tool of the same name straight away. An `mcp_toolset` definition additionally needs its server listed in `mcp_servers`, and `add_tools()` doesn't change that param.

```py
runner.add_tools({"type": "web_search_20250305", "name": "web_search"})
```